Clause references and a filled example sheet are two practices that improve a contract to ledger draft in Claude Cowork, where Claude extracts ASC 606 fields into a revenue recognition intake sheet. For the first, add "cite the section number for each extracted field" to the prompt, which puts the audit trail one click from the value. For the second, drop a completed example into the working folder, and Claude matches its column order, naming and dropdown values exactly.